Hand-writing a request to `metadata.google.internal` is one of the ways to obtain the Google identity token that Claude API Workload Identity Federation consumes, and the gcloud CLI provides another. A single command prints the token when given `https://api.anthropic.com` through `--audiences` along with the `--include-email` flag. That command is `gcloud auth print-identity-token`:

```bash
gcloud auth print-identity-token --audiences="https://api.anthropic.com" --include-email
```